# Troubleshooting: refused requests and failed disable calls

These entries cover the Claude API's Disable API Key endpoint, one of the beta organization endpoints, which turns a key off until it is enabled again.

**Symptom: an application's requests are refused after an administrator paused a key.**
This is the intended result. A disabled key has the `status` `inactive`, and the API refuses requests made with it. The condition is temporary in the sense that enabling the key again ends it.

**Symptom: you can't tell whether a key was disabled or ran out of time.**
Read the `status` field of the key's `BetaAPIKey` object, the record that describes an API key. It holds `"active"`, `"archived"`, `"expired"` or `"inactive"`, and disabling produces `"inactive"`. Then look at the dates. `expires_at` is an RFC 3339 datetime string giving the expiry time, and a `null` there means the key never expires. `created_at`, in the same format, tells you when the key was made, which helps separate keys with similar names.

**Symptom: the disable call itself returns HTTP 403.**
The status alone doesn't distinguish the endpoint's two specific errors, because both use 403. Open the response body and read `error.details.error_code`. The endpoint-specific values are:

- `api_key_requester_unconfirmed`
- `sandbox_egress_restricted`

**Symptom: the disable call fails with something else.**
Those two codes are not the whole list of possible failures. Like any method of the Claude API, this one can also return the general HTTP errors, so record the HTTP status and the full body when you report the problem.